**Q: A colleague says Claude Mythos 5 is already retired now that 5.2 exists. Do we need to scramble?**

Claude Mythos 5 has not been retired. Its status is "Active (verification required)," so the model remains in service for organizations verified through Anthropic's verification programs. It was released on June 9, 2026, and its retirement will come no sooner than June 9, 2027, one year after release. Read that as the earliest possible date, not as a scheduled shutdown day. Your colleague is right that a newer version exists: Claude Mythos 5.2 is the current Mythos model, and Anthropic offers a migration guide for when you plan the move.